A homeowners' association portal has already uploaded its meeting minutes to Claude Platform and holds the returned object in `$file`. The PHP developer now wants a summary and isn't sure how to tell Claude which upload to read.

Uploads made with the Claude Files API are referenced from a `document` content block in the user message. The block's `source` has type `file` and carries the ID under the PHP key `fileID`, with that exact capitalization. A `text` block beside it gives the instruction. With Anthropic PHP SDK 0.43.0 or later, no beta header is needed.

```php
$message = $client->messages->create(
    model: 'claude-opus-5-6',
    maxTokens: 1024,
    messages: [['role' => 'user', 'content' => [
        ['type' => 'document', 'source' => ['type' => 'file', 'fileID' => $file->id]],
        ['type' => 'text', 'text' => 'Summarize this document.'],
    ]]],
);
```

Both blocks sit in the same `content` array of one user message.